One request currently retrieves a Claude Enterprise organization's complete daily activity series, up to its maximum of 366 entries. A client has no cursor to put in `page`, since `next_page` always comes back null. Setting a small page size does not trim the output yet either; the 31-day range below is returned whole:

```
GET /v1/organizations/analytics/summaries?starting_date=2026-01-01&ending_date=2026-02-01&limit=10
```

The `limit` value (1-1000, default 100) is still accepted. This single-page behavior belongs to Get Activity Summaries in the Claude API, called with a `read:analytics` key.